# Worked example: answering a long response, then backgrounding a Claude Code session

Priya started Claude Code in her terminal and asked for a refactoring plan. Claude's response ran to 80 lines and ended with a question. Her `~/.claude.json` has `"externalEditorContext": true`, which puts Claude's previous response into the editor buffer as `#` comment lines, and it leaves `leftArrowOpensAgents` at its default of `true`.

**Opening the editor.** She presses `Ctrl+G`, and her prompt opens in her external editor. Claude Code keeps the last 50 lines of a response, so the earlier part of the plan is missing, and `# … (earlier output truncated)` marks the cut. The closing question survives because it is at the end.

**Writing the reply.** The bottom of the buffer looks like this after she types:

```text
# Should I start with the API layer or the tests?
# ─── Write your reply below this line ──────────────────────────

Start with the tests, then move to the API layer.
```

**Saving.** Claude Code removes the comment lines holding the response on save. Her prompt consists only of what lies below the marker line: `Start with the tests, then move to the API layer.`

**Stepping away.** With the prompt empty again, Priya presses `←`. Because she started this session in the terminal, Claude Code backgrounds it and opens agent view. The shortcut applies to an empty prompt, and the Boolean global config key `leftArrowOpensAgents` controls it. When agent view is available, she can find the same switch in `/config` as **← opens agents**.